**SSH allowlist is "Not set" in our admin console. Which host list does Claude Desktop use?**

For a device that has moved from its managed profile to an Enterprise Admin Console organization, Claude Desktop uses the console's `sshHostAllowlist`, the list of hosts allowed for SSH remote sessions. When the console shows it as **Not set**, the list in Claude Code's managed settings on the device takes over. The list in the old profile or its bootstrap server isn't used in either case.

There is also a window at each launch: until the app has downloaded the console's configuration, the list in Claude Code's managed settings on the device is the one in force.